The `name` parameter of the Claude API's beta Create User Profile endpoint (`POST /v1/user_profiles`) holds the real-world name of the entity the profile represents, whether a company or an individual. It is optional for all profiles, and its length is 1 to 255 characters. When `access_type` is `passthrough`, meaning the profile identifies a company the platform resells Claude access to, `name` is that company's name where it is known.

```json
{ "access_type": "passthrough", "name": "Example Corp" }
```